**How do I find the valid quickstart names for Managed Agents onboarding?**

*I've only ever seen `deep-researcher`. I thought I could type any short description of my agent there, like a keyword. Is there an actual list?*

The names come from a defined set of templates. In the `claude-api` skill, the Claude Managed Agents quickstart templates live in the `shared/managed-agents-quickstarts/` directory, and each accepted name is a file stem from that directory, meaning the file's name without its extension. Listing the directory shows your options.

Pass the stem after the subcommand:

```
/claude-api managed-agents-onboard deep-researcher
```

To describe your agent in your own words, run `/claude-api managed-agents-onboard` with no argument, which starts the interview.